**Four misreadings to avoid when wiring up Claude's code execution tool**

Claude's code execution tool lets the model run Bash commands and work with files in a sandboxed container during a Claude API request. Setup errors can come from names that look alike, so the list below pairs four mistaken beliefs with what the platform does.

1. *"The field called `code_execution` says whether the model has the tool."* The Models API exposes two fields with that word in them. Acceptance of the tool is reported at `capabilities.server_tools.code_execution.supported`, and that is the value to read before sending a request. The top-level `capabilities.code_execution` should not be used for this purpose.

2. *"The top-level field is just a shorter alias."* It answers a separate question: can code running inside the tool call the other tools listed in the request? That ability is what programmatic tool calling relies on.

3. *"A beta header must accompany the tool."* The three current types, `code_execution_20250825`, `code_execution_20260120` and `code_execution_20260521`, all work without an `anthropic-beta` header. Any model that supports code execution takes any of the three. Legacy code execution beta headers are still valid opt-ins, so finding one in existing code does not mean the request is broken.

4. *"Any type string beginning with `code_execution_` is current."* The type `code_execution_20250522` falls outside the current three and handles Python only. Anthropic documents how to upgrade from it to the latest tool version, and an integration that still names it should follow that migration.